**Check the inline-style policy before pasting the CSS**

One question settles where the styling for a "Sign up with Claude" or "Link your Claude organization" button lives: does the Content Security Policy allow inline styles? If it does, the supplied `<style>` block is pasted into the `<head>` of the page. If it doesn't, the same rules move into the site's own style sheet. Either way the rules come from the Claude button's CSS snippet, `claude-button.html`, part of Claude Platform OAuth, which is in beta.